**Q: We have a service account and I'd like to see which API keys run under its identity. And while I'm at it, can I find keys that aren't tied to any identity at all?**

Both questions are answered by the same filter on the Claude API's List API Keys endpoint, `GET /v1/organizations/api_keys`. The optional query parameter `principal_ids[]` is an array of strings, and it matches on the ID of the user or service account that a key acts as (the key's principal).

Pass your service account's ID to get the keys that act as that account. A user's ID works the same way. For the second case, send an empty value: it matches the API keys that act as neither a user nor a service account.